A product manager for an MCP server marketplace is drafting a slide on upstream protections. She has written that the official registry uses AI to filter junk listings and lets the community flag bad entries.

Both claims need to come off the slide. For the MCP Registry, the official metadata repository for public MCP servers and currently in preview, stricter rate limiting, AI-based spam detection and community reporting capabilities are future spam prevention measures under consideration. They are not among its current mechanisms. What she can list today is namespace authentication through GitHub, DNS or HTTP challenges, strict character limits and regex validation on free-form fields, and manual takedown by the registry maintainers. If she wants more now, her marketplace, as a downstream aggregator, can implement its own additional security checks, ratings or curation.